What Claude can reach in a connected Dropbox account is set by the user's own access. Files the person can already open are the ones Claude works with, and the permissions already in place in Dropbox continue to apply. This claim comes from the Claude plugin marketplace listing for the Dropbox plugin, which makes it twice: once in its opening summary and again in its longer description.